"Above your cost limit" is one of the reasons that a lever can be marked "not tried" in the options table of a measured latency search on a Claude API workload. The limit is a cost per task, which is separate from the budget for measuring. An entry with this reason includes the lever's price. Where the limit in force is the default and not a figure that the user named, the entry also says that no extra cost was agreed.